**In Java, I catch `AnthropicServiceException` around my Claude streaming code, but a dropped Wi-Fi connection went straight past it. Why?**

`AnthropicServiceException` covers what the Claude API itself reports: every error response and every error event sent inside a stream. A dropped connection is a transport problem, and the Java SDK raises `AnthropicIoException` for that, whether it is a connection failure, a client timeout, or a drop in mid-stream. Two more classes in `com.anthropic.errors` complete the picture. `SseException` catches only stream error events, and `AnthropicException` catches everything named here.

```java
try {
    // streaming call
} catch (SseException e) {
    // error event in the stream
} catch (AnthropicServiceException e) {
    // error response
} catch (AnthropicIoException e) {
    // connection failure, timeout, mid-stream drop
}
```

`SseException` goes first because the broader service class would also catch those events.